Chunk, the agent CircleCI built with Claude, can spin up a customer's build environment as a sandbox that has the right dependencies and tools. It can do so because customers have already described their build environments in their CI (continuous integration) configuration. The context given to Claude depends on the task: for build failures it receives logs, and for tests it receives results from previous runs.